**A conversation about budgets and idle Managed Agents sessions**

Two engineers discuss a webhook handler for Claude Managed Agents sessions that have a budget, a cap at which the session pauses. Budget amounts are in cents, so "500" is $5.

**Noor:** My plan is to treat `session.status_idled` as "the agent wants something from us."

**Tomás:** Often it does: a tool approval, a custom tool result or the next message. It fires for a budget pause too. And with async tools, it might not fire for a call that waits on you.

**Noor:** Can I tell the cases apart from the payload?

**Tomás:** No, the payload is thin. Retrieving the session doesn't help either, because the session object has no `stop_reason` field. List the session's events and read `stop_reason` on the latest `session.status_idle` event. Mind the spelling: the webhook ends in `idled`, the session event in `idle`.

**Noor:** Suppose it says `budget_reached`.

**Tomás:** Then any further `user.message` event gets a 400. Changing or removing the budget is the only way to resume.

**Noor:** Why not rely on `session.budget_reached`?

**Tomás:** Subscribe to it, since it tells you the session reached its budget and paused. Expect it at most once for each budget value.

**Noor:** Our sessions are multiagent.

**Tomás:** A child thread stopped by the session's cap produces `session.thread_idled`. If the whole session pauses at the cap, `session.status_idled` fires as well, and the stream's `session.status_idle` carries `stop_reason: budget_reached`. One exception applies: when another thread is waiting on a tool ask, that ask outranks the cap at the session level.

**Noor:** So a different stop reason doesn't prove we're under budget.

**Tomás:** Correct.